The Tripadvisor plugin is an entry in the Claude marketplace. It is a server that provides tools for querying Tripadvisor's hotels data. The listing presents it with the line "Find your perfect hotel based on Tripadvisor reviews," which describes what a user does with it: pick a hotel using the reviews found on Tripadvisor.